The concept-map template in the Playground plugin's playground skill prescribes a layout with three areas. A canvas sits at the top and holds draggable nodes, the edges between them, and tooltips that appear on hover. Beneath the canvas are two panels. One is a sidebar containing knowledge levels, connection types, a node list and actions. The other is the prompt output, which carries a Copy button.